**Cleaning up after clients that quietly stop asking**

Lindiwe's MCP server joins a Slack channel for every agent that checks for new messages. Agents get shut down without notice, and the bot stays in channels nobody reads. She has been running a nightly script to clear them out.

The MCP Events extension (SEP-3415, Final, created 2026-10-05) handles this in its non-normative SDK guidance. Clients that call `events/poll` never announce that they are leaving, so the SDK treats poll subscriptions as leased, which keeps upstream resources from leaking. A lease is identified by a key built from the principal, the event name and the arguments. The first poll request carrying a given key triggers `on_subscribe`, the setup hook. Every later poll for that key renews the lease. Once the lease runs out without renewal, the SDK fires `on_unsubscribe`, where Lindiwe's code leaves the channel. Her nightly script is no longer needed.